While comparing identity providers for a newsroom's MCP server, Viktor watches the redirect that follows a test login. One product sends back only `code` and `state`. Another adds a value saying which server produced the response, and he wonders whether that difference matters.

The extra value is `iss`, the issuer parameter from RFC 9207. An authorization server used for MCP should return `iss` in authorization responses. If it does, it must advertise that in its metadata:

```json
"authorization_response_iss_parameter_supported": true
```

MCP clients rely on both parts. A client records the `issuer` from the validated metadata before it opens the browser, and validates `iss` against it before exchanging the code. When support is advertised, the client must reject a response that leaves `iss` out. Viktor prefers the second product and confirms that its metadata carries the flag.